**I've always set my own custom instructions for Claude. Now my company is on Enterprise and someone mentioned "organization instructions." Are those the same setting, just shared?**

They're two separate levels. Claude supports organization instructions and individual user instructions, and they differ in who sets them, whom they affect, and who can see them.

Organization instructions, available on Team and Enterprise plans, are set by Owners and Primary Owners. They apply to all people in the organization in chat, Claude Cowork, and Claude Code, and only Owners and above can view or edit them.

Individual user instructions are the ones you write yourself. Each user sets their own, they affect only that person's conversations, and only that user can view or edit them.